Imagine deleting an `anthropic_federation_rule` block and running `terraform plan` with the Anthropic Terraform provider. If the rule is protected, planning ends in failure and no resource gets destroyed. Running `terraform destroy` against it produces that result too. The guard outlasts the block because its setting comes from Terraform state, which `lifecycle { prevent_destroy = true }` can't match after the block is gone. The argument responsible is `deletion_protection`.